**We'd love to stop storing a long-lived Claude secret for our batch workers altogether. They use a legacy workspace key today. Possible?**

It is, provided the workers have an identity provider. For a workload with one, the replacement for a legacy workspace key is Workload Identity Federation, an authentication method for the Claude API that needs no long-lived key. You wouldn't create a personal or service account key for those workers at all.

The identity provider is the deciding condition. If your workers run on servers where none is available, Workload Identity Federation isn't the path, and you replace the workspace key with another Developer API key instead. For a shared or unattended workload like batch processing, that means a service account key, which doesn't stop working when one person leaves.